**Q: Slash commands in the Celigo plugin for Claude: what are they?**

The Claude marketplace listing for the Celigo plugin shows these six slash commands:

- `/celigo-handlebars` authors or debugs a Celigo Handlebars expression.
- `/celigo-mapping` builds a Celigo field mapping.
- `/celigo-plan-integration` plans a new Celigo integration from requirements. It is design only and creates nothing.
- `/celigo-review-config` reviews a Celigo resource config that the user pastes in.
- `/celigo-sql` writes SQL for a Celigo RDBMS export or import.
- `/celigo-troubleshoot` diagnoses a failing, partial, empty, or stuck Celigo flow. It is described as read-only until the user asks for the fix.